Tier 5 connectors, as listed in the failure table of the custom-connector skill in Anthropic's Claude for Manufacturing plugin, break in two related ways. They run into task limits on the plan tier, and they carry a per-task cost that scales with volume nobody budgeted for. Tier 5 is one of the skill's numbered connector categories, and Claude is told to state this failure mode before handing such a connector over.